**Q: Hi! One of my colleagues says an admin switched on the option where Claude, working in a browser, finds those one-time login codes and asks you to approve them. Can I confirm that through the Claude Compliance API, and what's it called there?**

You can. Query the activity feed at `GET /v1/compliance/activities` and find a `ClaudeOrganizationSettingsUpdated` activity whose `updates` array has an entry with the type `browser_sign_in_code_lookup_enabled`. That entry records a change to the organization setting that lets members have Claude find one-time sign-in codes and offer them for approval in its browsers. Its `previous_value` (before the change) and `current_value` (after it) are each a boolean or null. A switch from off to on would appear as:

```json
{
  "type": "browser_sign_in_code_lookup_enabled",
  "current_value": true,
  "previous_value": false
}
```